Orchestration patterns and path names are kept in different places in the `rest-api` skill of the Zoom plugin (Anthropic's `knowledge-work-plugins` repository). For orchestration patterns, the skill's `examples/` folder is the place to look, but paths found there should not be treated as canonical. For discovering which Zoom Workforce Management API endpoints exist, the intended file is the inventory `references/workforce-management.md`, which states this division of roles in its notes.